**I assumed Claude Code blocks a self-hosted session from connecting to random hosts. Is there a setting I have to switch on so the runner enforces that?**

Restricting outbound traffic is your job, done at your own network boundary. Claude Code has no way to verify or enforce default-deny egress (blocking every outbound destination that isn't explicitly allowed) for a self-hosted environment, so the operator has to apply it, and has to do so on every environment.

It matters because the code a session runs is directed by the model, and that code can try to open connections to any host. A default-deny rule at the network layer limits where such attempts can end up. Self-hosted environments are in public beta on Team and Enterprise plans.